**We're moving our tool loop to adaptive thinking on Claude Opus 5.6. I assume we still have to send the interleaved thinking beta header?**

You don't have to. In the Claude API, adaptive thinking makes interleaved thinking automatic, meaning Claude can think between tool calls and reason about each result with no extra opt-in. A setting like this one is enough:

```python
thinking={"type": "adaptive"}
```

The `interleaved-thinking-2025-05-14` beta header is for the legacy mode, manual extended thinking (`thinking: {"type": "enabled", "budget_tokens": N}`). Claude Opus 5.6 (`claude-opus-5-6`) always uses adaptive thinking, and Claude 4.7 and later models return a 400 error for manual extended thinking. In Python, the regular `client.messages.create` call handles this request.